A complex prompt for a Claude support chatbot is easier to debug when it is written in subsections, because each part can be adjusted quickly on its own. Anthropic's Python customer support example for the Claude API, built for a company called Acme Insurance, applies this to product information. Every product gets its own string constant in `config.py`. Car coverage details go in `STATIC_CAR_INSURANCE`, and electric vehicle details go in `STATIC_ELECTRIC_CAR_INSURANCE`.

```python
# config.py (contents shortened)
STATIC_CAR_INSURANCE = """<static_context>
Car Insurance Coverage: ...
</static_context>"""
STATIC_ELECTRIC_CAR_INSURANCE = """<static_context>
Electric Car Insurance: ...
</static_context>"""
```